A fund accountant closes each trading day with two sets of books that ought to agree and often do not. She wants the mismatches found, explained and written up for her controller, and she does not want to build the whole process from nothing.

The GL Reconciler managed-agent template is built for this job. It lives in Anthropic's GitHub repository anthropics/financial-services, in the directory `managed-agent-cookbooks/gl-reconciler`. Given a trade date and a set of asset classes, the agent finds breaks, meaning places where the general ledger (GL) and the subledger disagree. It then traces the root cause of those breaks and produces an exception report. That report is meant for controller sign-off, so the accountant's controller is the person who reviews and approves the result.